A developer whose application calls Claude Fable 5.1 on the Claude API, and who wants those requests to go to Claude Fable 5.2, starts by changing the model string. Where Python code assigns the older ID, only the final digit differs in the new one:

```python
model = "claude-fable-5-1"  # Before
model = "claude-fable-5-2"  # After
```

Requests that carry the second value select Claude Fable 5.2, whose model ID is `claude-fable-5-2`.